# Side by Side: Three Web Search Definitions in the Claude API

Web search is a server tool, meaning Anthropic runs it for Claude. These three definitions differ only slightly, yet they reach the web by different routes.

```json
[
  {"type": "web_search_20250305", "name": "web_search"},
  {"type": "web_search_20260209", "name": "web_search"},
  {"type": "web_search_20260209", "name": "web_search", "allowed_callers": ["direct"]}
]
```

The array is for comparison only. The deciding field is `allowed_callers`, which lists who may invoke a tool: Claude itself (`"direct"`), a code execution container (a value such as `"code_execution_20260120"`), or both.

| | First | Second | Third |
|---|---|---|---|
| Caller | `["direct"]`, by default | Code execution only, by default | `["direct"]`, set explicitly |
| Dynamic filtering | No | Yes | Disabled |
| Zero Data Retention (ZDR) eligible | Yes | Not by default | Yes |

**Why the second loses ZDR eligibility.** Dynamic filtering applies filters to search results through internal code execution, and that dependency keeps `_20260209` and later versions out of ZDR by default. The third definition skips the code execution step by admitting direct calls only.

**What the second needs from you.** No `code_execution` tool is required. The API provisions code execution when dynamic filtering runs, and web search and web fetch share one container. If you add the tool anyway, choose `code_execution_20260120` or later, since older versions are rejected next to these web tools.

**Where the second fails.** A model without programmatic tool calling support needs the third form. Otherwise the API returns a validation error saying to set `allowed_callers: ["direct"]`.

Web fetch follows the same pattern, with `web_fetch_20250910` as its ZDR-eligible basic version. It carries one extra caveat: a site's publisher might retain parameters passed in a fetched URL, even in a ZDR-eligible configuration.